**Q: Where do I get the object that sends video frames into a Zoom meeting? I can't find anywhere to construct it.**

The Zoom Meeting SDK hands it to you. When you implement the virtual camera interface `IZoomSDKVideoSource`, the `onInitialize` callback receives an `IZoomSDKVideoSender*`, and your class stores it to send frames later. The Zoom plugin's Windows example in anthropics/knowledge-work-plugins keeps it in a member named `video_sender_` and sets that pointer back to `nullptr` in `onUninitialized`:

```cpp
void onInitialize(IZoomSDKVideoSender* sender, 
                  IList<VideoSourceCapability>* support_cap_list, 
                  VideoSourceCapability& suggest_cap) override {
    // Store the sender - you'll use this to send frames
    video_sender_ = sender;
    std::cout << "Video source initialized" << std::endl;
}

void onUninitialized() override {
    video_sender_ = nullptr;
}
```